**Q: My Zoom App's OAuth redirect is failing and I can't tell what reaches my server. Can I see the traffic somewhere?**

Use ngrok's request inspector, a local web UI that ngrok provides. It shows all HTTP requests to your tunnel, the HTTPS address that ngrok forwards to your local server, together with request and response headers and bodies. It can also replay failed requests. The Debugging Guide in the Zoom plugin's `zoom-apps-sdk` skill, part of Anthropic's knowledge-work-plugins repository, calls the inspector "invaluable for debugging OAuth redirects and API calls." In the guide's setup the OAuth redirect URL is `https://xxxxx.ngrok.io/auth`, so requests to `/auth` are the ones to examine for your problem.